Mei, a graduate student, moves between a MacBook at her desk, an iPhone on the bus, and a web browser in the department lab. Before she lets Claude remember her sign-in for a bookseller's site, she wants to know where that remembered sign-in can be used.

Anthropic's changelog entry of Dec 18, 2026 lists where saved logins for Claude's browser tasks work. Saved logins let Claude sign in to a site with a login the user saved once. They work in the cloud browser, which is itself in beta, on web, Mac, and iOS. All three platforms Mei uses are on that list. The entry names two products for the feature, Claude and Claude Duet.

Access also depended on plan and country: at announcement, saved logins were in beta and rolling out gradually on Pro, Max, and Ultra plans in the US.